However polished it looks, a draft or triage produced by the Litigation Counsel Plugin (litigation-legal) in Anthropic's claude-for-legal repository is not final while bracketed flags remain unresolved in it. The README treats each flag as work that someone still has to do, and rejects reading them as disclaimers. These flags are the plugin's inline markers, and there are three of them:

```
[CITE: specific cite needed]
[VERIFY: specific fact]
[SME VERIFY: specific judgment call]
```